Turning on caching can, in certain cases, raise a Claude API bill without saving anything, and this happens when automatic caching is the only mechanism in use. Agent loops have a sturdier arrangement available. The unchanging opening of the request gets its own marker, and the accumulating turns are left to the automatic mechanism. In API terms, that means one explicit `cache_control` breakpoint on the static prefix together with top-level automatic caching for the tail.